# Design note: effort conventions for a team using Claude Code

**Goal.** Developers should be able to adjust the effort level, Claude Code's trade between token spend and capability, and our subagents should run at levels we chose.

**Baseline version.** Everyone connects with a Claude subscription or an Anthropic API key. For those connections, the effort keyboard shortcuts start at Claude Code v2.1.311 and need a session that fetches feature flags. The `Ctrl+X =` and `Ctrl+X -` shortcuts need v2.1.323 or later, so we standardize on v2.1.323 to have both pairs. A move to a cloud provider would raise the requirement to v2.1.354, with model conditions added, and a Claude apps gateway would remove the shortcuts.

**Opting out.** Developers who don't want keyboard changes can turn them off. The shortcuts belong to two keybinding actions, `chat:increaseEffort` and `chat:decreaseEffort`, and turning them off means unbinding every key listed for both. Removing only `Shift+Up` and `Shift+Down` is incomplete, because the `Ctrl+X` keys are shortcuts for the same changes.

**Subagents.** A subagent or teammate with no other level set takes the level picked in the session, or set with `--effort`, only when it shares the main conversation's model. When it runs on another model, the session's level doesn't apply to it. Several of our subagents use a different model from the main conversation, so raising effort in the session would leave them unaffected. We therefore set `effort` in the definition of each subagent whose level matters.

**Limits of that choice.** A definition's `effort` can be overridden by the subagent's invocation, `CLAUDE_CODE_EFFORT_LEVEL` applies in its place when set, and a `maxEffortLevel` setting or an organization effort cap still limits the level.